AI Fluency: Framework & Foundations is the course that AI Fluency for Builders, on Claude Academy, builds upon. The builder course adapts that material for product people, engineers and makers, and it covers the foundational AI Fluency concepts only lightly. Participants who want a deeper understanding should complete AI Fluency: Framework & Foundations before they begin the builder-focused curriculum.